**Found a three-day-old 503 on a revoke-by-profile call to Claude Platform OAuth that nobody retried. How do I clean up now?**

Send each stored `connection_id` for that profile to the revocation endpoint, one per request. In Claude Platform OAuth (beta), a `user_profile_id` revocation that returned `503` should be retried within a day, and you're past that window. A late retry with `user_profile_id` still ends the profile's active connections. However, it doesn't revoke what's left of the connections that the failed request ended, such as their OAuth tokens. Revoking by `connection_id` clears those leftovers.

A `connection_id` request that returns `503` has no such deadline and can be retried at any time, with backoff and a new client assertion.